The Lens Studio extension, a Claude marketplace plugin for building, debugging, and generating Lenses for Snapchat and Spectacles, has three entries under the Tools heading of its listing. They appear in this order: Set Lens Studio Property, Install Lens Studio Package, and Generate Texture.